# Glossary: programmatic tool calling and its three implementations

**Programmatic tool calling.** A technique in which Claude writes code that calls tools, instead of returning to the model for each call. Tools are presented as callable Python functions, which draws on Claude's training on large amounts of code. The pattern is general and can be run on Anthropic's infrastructure or on your own.

**Tool composition.** Combining tools through chained calls, loops and conditionals. These are ordinary Python control flow, and they replace a series of model round trips.

**Result processing.** Work that Claude's code does on large tool outputs: filtering them, aggregating them or writing them to files. Only the final output enters the context window.

**Client-side direct execution.** A do-it-yourself implementation. Claude receives a code execution tool and a description of the functions available in that environment, then calls the tool with code. Your application runs that code locally, where the functions are defined, with no sandbox around it.

**Self-managed sandboxed execution.** A second do-it-yourself implementation, identical from Claude's point of view: same kind of tool, same function descriptions, same submitted code. The code runs in a sandboxed container on your infrastructure with security restrictions, such as no network egress. It suits cases where security is critical and Anthropic's managed solution doesn't meet your requirements.

**Anthropic-managed execution.** The Claude Platform feature itself, which is sandboxed execution delivered as a managed service. Anthropic handles container management, code execution and secure tool call communication. It is safe and secure by default, and its opinionated Python environment and instructions are optimized for Claude. It requires the code execution tool at version `code_execution_20260120` or later and a supported model, such as Claude Opus 5.6 or Claude Haiku 5.5. Claude Haiku 4.5 accepts that tool version but doesn't support the feature.